Changing the address of an MCP server in an agent's configuration affects the vault credential meant for that server, because the API pairs the two using only the URL. In the beta Anthropic Terraform provider, the agent's side of the pair is its `mcp_servers` entry. The credential's side is `mcp_server_url` on `anthropic_beta_vault_credential`, and it must hold the same URL as the agent's entry.